The manager of a bicycle shop runs fitting appointments, and summer hours begin next week. She wants to know which slots are open for fittings, what schedule governs them, and how to change it for that one kind of appointment.

Calendly's listing in the Claude marketplace includes three tools about the availability of an Event Type, which is how she has set up her fittings in Calendly:

```
event_types-list_event_type_available_times
event_types-list_event_type_availability_schedule
event_types-update_event_type_availability_schedule
```

The names separate two ideas, available times and the availability schedule. The first tool lists times, the second lists the schedule, and the third is the only one of the three named for making an update. Adjusting availability is among the things the listing says users can do through simple conversations, so she would add Calendly to Claude and describe her summer hours.